A local newsroom's agent does everything through shell commands, and editors have filed four complaints. It published without approval, overwrote a reporter's fresh edit, buried a question in plain text, and searched the archive slowly.

Each complaint matches one reason to promote an action from bash to a dedicated tool in an agent on the Claude API. A dedicated tool gives the harness (the code handling Claude's tool calls) typed arguments for one action.

- **Security boundary:** a publishing tool can be gated behind user confirmation.
- **Staleness checks:** an `edit` tool can reject writes to a file that changed since Claude last read it.
- **Rendering:** a question tool can appear in custom UI.
- **Scheduling:** read-only tools like `glob` and `grep` can be marked parallel-safe.

Actions with none of these needs can remain in bash.